The leading indicators for parallel Claude Code sessions are two: concurrent sessions per engineer while review quality holds, counted from the OpenTelemetry export, and the share of the day spent steering rather than waiting. The lagging indicator is changes merged per engineer per week. That figure is read alongside the rework rate, which is determined from the PR history.